**Can I just install Claude Code through npm? My laptop has an old Node on it.**

*I already manage my command-line tools with npm and would rather not add another installer. Will an ancient Node version block me?*

Claude Code is available as a global npm package:

```bash
npm install -g @anthropic-ai/claude-code@latest
```

The stated requirement is Node.js 18 or later. An older Node.js doesn't stop the install under npm's default behavior: you see an `EBADENGINE` warning, and npm finishes installing anyway. Before running the command, check `npm --version`, because npm 12 needs a different procedure, and leave `sudo` off the command.